**Q: Do I really have to create a LiteLLM user by hand for every employee before we roll out Claude Desktop SSO? It's a brand-new gateway.**

You don't. LiteLLM rejects a user who has no user record, but a gateway with no existing user records to preserve can create them at first sign-in. Add `user_id_upsert: true` under `litellm_jwtauth` in your LiteLLM `config.yaml`. For Okta, the block looks like this:

```yaml
general_settings:
  enable_jwt_auth: true
  litellm_jwtauth:
    user_id_jwt_field: sub
    enforce_rbac: true
    user_id_upsert: true
```

With Microsoft Entra ID, `user_id_jwt_field` is `oid`. Leave the rest of the token-validation settings in place, including `JWT_PUBLIC_KEY_URL`, `JWT_AUDIENCE`, and `JWT_ISSUER` under `environment_variables`.